**Range and tag limits when grouping only by project or tag**

*Grouping by project and project tags, nothing like `model`. How long a range at each bucket size?*

In the Usage and Cost Analytics API's project reporting beta (header `analytics-usage-cost-2026-08-24`), the bucket size is `time_bucket_width`. With no other dimension, the limits are:

| `time_bucket_width` | Longest range | Project tags in `group_by[]` |
| --- | --- | --- |
| `1d` or not set | 31 days | Up to 5 |
| `1h` | 3 days | Up to 1 |
| `1m` | 6 hours | Up to 1 |

"No other dimension" still holds if you also group by `cost_type` or `token_type`. Note that finer buckets reduce the tag allowance as well as the range: an hourly report grouped by two project tags returns a `400` error.